**What is BlackRock Advisor Center in the Claude marketplace, and who is it meant for?**

BlackRock Advisor Center is a connector listed in the Claude marketplace on claude.com, and it is intended for financial advisors. Its tagline reads "Build, analyze, and compare portfolios for advisors." The connector brings Advisor Center 360° insights and analytics into Claude, so an advisor can work with client portfolios from there. The listing sums up its purpose as analyzing client portfolios, understanding risk, stress testing market scenarios, and comparing investment alternatives. An advisor adds it with the "Add to Claude" button on the listing page.